**Raising or removing the `budget`: timing decides which scripts live**

Raising or removing the `budget` keeps scripts alive at the cap only if it happens before any open call on their thread gets a result. For a call that waits on you, that means before you answer. Otherwise, in a Claude Managed Agents session with async tools, the server ends a script that makes another call after its first budget error, along with scripts it had paused because the agent has a lot of unread output. On a thread where only MCP Tasks run, the server cancels them and ends their scripts.